`--no-verify` appears in Anthropic's sample autonomy-and-safety prompt for Claude Opus 4.6 as an example of bypassing safety checks, which Claude is told not to do. It belongs to the prompt's final paragraph, about how to act when blocked. That paragraph also covers unfamiliar files, which should not be discarded because they may be in-progress work:

```text
When encountering obstacles, do not use destructive actions as a shortcut. For example,
don't bypass safety checks (e.g. --no-verify) or discard unfamiliar files that may be
in-progress work.
```